**Troubleshooting: no upgrade steps for version 1 in the Anthropic TypeScript SDK repository**

*Symptom.* A developer wants to move a project to version 1 of Anthropic's TypeScript SDK, the software development kit kept in the `anthropics/anthropic-sdk-typescript` repository. They open the repository's page titled "Migration guide" expecting a list of steps and find a single sentence instead.

*Cause.* Nothing is missing from the developer's copy. That page holds no upgrade instructions of its own. Its one sentence directs readers to the migration guide in the Claude API docs, which is where the instructions for reaching version 1 are published.

*Resolution.*

1. Leave the repository page, since it has nothing further to apply.
2. Open the migration guide in the Claude API docs.
3. Follow that guide to upgrade the project to version 1 of the TypeScript SDK.

*A source of confusion.* Both documents go by the name "migration guide." The one inside `anthropics/anthropic-sdk-typescript` is a pointer, and the one in the Claude API docs is the guide a developer follows for the version 1 upgrade.